**Scope of `sshHostAllowlist`**

`sshHostAllowlist` in Claude Desktop on third-party (3P) restricts one thing: the hosts that Claude Desktop connects to for SSH remote sessions, the Code sessions whose Claude Code engine runs on another machine (version 1.40609.0 or later). It has no effect on what the device can reach over SSH from a terminal. Administrators who need to limit terminal SSH access, or who need a hard boundary anywhere, use network controls for it.